The tool server that Mei's quality assurance team has to test is hosted remotely and expects a bearer token with requests. She needs to give the test script both the address and the credential.

`scripts/evaluation.py`, from the mcp-builder skill in Anthropic's anthropics/skills repository, has two options for MCP servers reached over the `sse` (Server-Sent Events) or `http` transports. `-u`/`--url` is the MCP server URL. `-H`/`--header` supplies HTTP headers written in `'Key: Value'` format. The skill's evaluation guide shows an SSE run with two headers:

```bash
python scripts/evaluation.py \
  -t sse \
  -u https://example.com/mcp \
  -H "Authorization: Bearer token123" \
  -H "X-Custom-Header: value" \
  evaluation.xml
```

Mei replaces the example URL and token with her own. For these two transports the server must already be running before the evaluation begins, because the script only connects to it at the given URL.